An oral-history nonprofit has given its volunteer developer, Graham, a backlog of recorded interviews that already live in storage. Nobody needs the text today, and next week would be fine. He is deciding how to process them.

The Scribe skill in the partner-built Zoom plugin recommends Zoom Scribe's batch mode for three conditions: many files must be processed, transcripts can arrive later, or storage-centric workflows fit better than direct upload. Graham's backlog meets every one of them.

Batch mode is asynchronous. He submits work with `POST /jobs` and then follows it through status checks or a webhook. The skill also lists batch mode as best for archives and long media, whereas Scribe's fast mode, `POST /transcribe`, is best for one short file and interactive use.